A wedding photographer wants help following up with couples who inquired: she'd like to see what they last wrote to her and offer times when she is free to meet. She is deciding between HubSpot and Zoho CRM and hopes the right choice will spare her from connecting anything else.

The choice won't change that. Anthropic's Small Business plugin treats HubSpot, Monday.com, Salesforce and Zoho CRM as peers, and whichever is connected becomes the CRM of record, the one CRM its skills read. The plugin's shared CRM-of-record reference states that a skill needing email context or open time slots "still needs Gmail and Calendar regardless of which CRM is behind it."

For her follow-ups, the couples' messages come through Gmail and her free slots come through Calendar. The CRM she picks supplies the leads and deals alongside them.